BlueFlame AI treated consistency and reliability as paramount when it chose Claude for its investment analysis platform. CTO Ed Chu said, "Our clients expect deterministic outcomes—they can't afford randomness in their analysis." He also reported, "Through our testing, Claude has proven to be consistently reliable." The finding is BlueFlame's own, and Anthropic's case study, where it appears, does not name the Claude model version that was tested.